# Timeline of a breakdown, from stoppage to morning report

This timeline follows the five steps of `breakdown-to-next-report`, a skill in Anthropic's Claude for Manufacturing plugin.

**Step 1: the stoppage.** A machine goes down.

**Step 2: reading the evidence.** The skill has Claude read four things together rather than one at a time: the recent sensor window, the maintenance history, the technician's photographs and the manufacturer's manual. The history includes its free-text close-out notes, where technicians recorded in prose what they found. The skill calls these notes "the highest-signal input and the least used," because nobody ever aggregates them.

**Step 3: ranking the causes.** Claude is told to list the likely causes in order. Each candidate comes with the evidence supporting it, the cheapest and fastest test that tells it apart from the others, and the expected fix. Each also cites the specific prior work orders behind it, which lets the technician read what was actually done last time. A candidate that has no citation is a guess, and it is labelled as one.

**Step 4: the technician at the machine.** The technician works down the list. The chain pauses here by nature. The plugin does not enforce this pause as an approval gate; a person is working on a physical machine, and the chain simply has nothing to do until that work is done.

**Step 5: the next production report.** The diagnosis and the downtime that resulted from the failure pass through the `daily-production-report` skill into the report's downtime log and exceptions.